The address `knowledge-mcp.global.api.aws` is where the Awsknowledge component connects, according to its entry in the Claude marketplace. Two other components shipped in the same plugin, Cloudwatch and Aurora Dsql, are listed as running on the user's own computer. All three appear under "What's included" on the page for Databases on AWS, the plugin that provides database guidance for the AWS database portfolio.